During code review, Lena notices that a colleague's page acts on every message sent to it by the framed Zoom meeting, without checking where a message came from. She wants a reference pattern to point to.

The "Web SDK Embedding" guide in the Zoom plugin, a partner-built Claude plugin in Anthropic's knowledge-work-plugins repository, supplies a listener for `postMessage` traffic that works in either the parent page or the iframe:

```javascript
window.addEventListener('message', (event) => {
  // Verify origin
  if (event.origin !== 'https://trusted-domain.com') return;
  
  const { type, ...data } = event.data;
  
  switch (type) {
    case 'MEETING_STATUS':
      handleMeetingStatus(data);
      break;
    case 'LEAVE_MEETING':
      handleLeaveMeeting();
      break;
  }
});
```

The order matters. The listener first compares `event.origin` with a trusted domain and returns early on a mismatch, so messages from other origins are never handled. Only then does it switch on `type`, such as `MEETING_STATUS` or `LEAVE_MEETING`.